**My project feels like it keeps getting bigger, but I can't put my finger on why. Are there warning signs I should be watching for?**

That growth is called scope creep, and the write-spec skill in Anthropic's product-management plugin lists five signs of it.

The first is that requirements keep getting added after the spec is approved. The second is that "small" additions accumulate into a significantly larger project. Third, the team is building features no user asked for, the "while we're at it..." kind of work. Fourth, the launch date keeps moving without explicit re-scoping. The fifth sign is that stakeholders add requirements without removing anything.